# Decision Guide: SDK, `ant` CLI, or curl for the Claude Admin API

The Admin API lets code administer an organization on the Claude Platform. Since August 26, 2026, much of it is reachable from the `ant` command-line tool and from the client SDKs. The right tool depends on the resource.

**Choose an SDK or the `ant` CLI for these resources:**

- organization info
- members and invites
- workspaces and workspace members
- API keys
- rate limits
- service accounts
- workload identity federation issuers and rules
- customer-managed encryption keys

Seven SDK languages have the support: Python, TypeScript, C#, Go, Java, PHP, and Ruby. The methods live under `client.beta.organization`.

**Choose curl for these**, which stayed curl-only in the August 26, 2026 release:

- usage and cost reports
- Claude Enterprise user-management endpoints
- Claude Enterprise analytics endpoints

**Check which kind of member you mean.** Members and invites appear in the SDK coverage, yet the user-management endpoints for Claude Enterprise (claude.ai) organizations, which handle members, invites, groups, and custom roles, were left out of that release. Those Enterprise endpoints are not in beta, having left it on August 19, 2026. A curl request for groups or custom roles can omit `anthropic-beta: ce-user-management-2026-07-13`, and one that includes it is accepted unchanged. Leaving beta and gaining SDK support are separate events.

**Pick a credential.** The CLI and SDKs read either of two environment variables for Admin API calls:

| Credential | Variable |
|---|---|
| Admin API key | `ANTHROPIC_API_KEY` |
| OAuth token with `org:admin` | `ANTHROPIC_AUTH_TOKEN` |

As an example, a team that provisions workspaces and also pulls a monthly cost report would, with the August 26, 2026 coverage, write the provisioning in an SDK and fetch the report with curl.